An app-specific ID, plus a name and an email address if the app asks for them: that is what a third-party app can get when someone logs in with a Claude account. Access to that person's Claude data, plan or billing is never part of it. This is the behavior of Sign in with Claude, a beta feature in which Claude serves as the OpenID Connect provider.